Usable now or lab-only: each theme in a Field monitor digest (a Claude Managed Agents quickstart) gets a verdict of that kind at its end. Ahead of the verdict come a single paragraph of synthesis and the two or three strongest sources. The themes themselves are clusters, grouped by idea and not by where posts were published, and each carries the claim or shift as its title. The prompt calls the closing verdict the "so what" line.